Gym owners who use a membership analytics product ask Claude how sign-ups changed over the year and get rows of numbers as text. When they create a new class, Claude asks for each detail in turn. Priyanka, the product's developer, wants a chart for the first case and fields to fill in for the second, right inside the conversation.

An MCP App does this. It is interactive UI, such as a form or a chart, that a Claude plugin's MCP connector shows in the conversation. The connector is the piece that gives Claude access to the product through a remote MCP server that the developer builds and hosts, and the UI sits on that connector.

Priyanka builds the sign-up chart and the class form as MCP App UI on her connector. This piece is optional, and a plugin is complete without it.